`output_format`, the argument of `client.messages.parse` in the Claude Python SDK, accepts a Pydantic model that nests other models. This lets structured outputs, the feature that makes a response follow a schema sent with the request, describe repeated records. Below, `Invoice` has four simple fields plus `line_items`, a list of `LineItem` entries, and is passed as `output_format=Invoice`.

```python
from pydantic import BaseModel


class LineItem(BaseModel):
    description: str
    quantity: float
    unit_price: float


class Invoice(BaseModel):
    invoice_number: str
    date: str
    total_amount: float
    line_items: list[LineItem]
    customer_name: str
```